**Faster file lookups in large VS Code workspaces with `rg`**

Having `rg` available on the `PATH` makes file lookups quicker in big workspaces for people who use Claude Code in VS Code. The order of matches is close to what the terminal gives, and typos are forgiven less than before. This improvement to the extension's @-mention file search was released on November 17, 2026, as part of Claude Code 2.1.327.